Working with a CKAN-based open data portal can mean searching datasets with Solr syntax, querying the DataStore to analyze tabular data, browsing organizations and groups, or reading metadata. An MCP server in the Claude marketplace offers tools for all four of these tasks, by its listing's own account, which calls the search "advanced" and the metadata access "complete." The server's name is CKAN MCP Server.